Someone who wants to ask Claude about their meetings can find an entry in the Claude marketplace whose tagline is "Chat with your meetings to uncover actionable insights." The page carries a link labeled "Add to Claude," so it can be added directly from there. That entry is Fellow.ai, and its address is claude.com/marketplace/plugins/fellow-ai.